# How to link a Claude Code status line to a GitHub repository (Bash)

The Claude Code status line is a bar at the bottom of the interface. It runs a shell script that you configure, passes it JSON session data on stdin, and displays whatever the script prints. That output can include a link that opens your repository in a browser.

1. Read the JSON input and extract the model name with `jq`.
2. Ask git for the remote with `git remote get-url origin`.
3. Rewrite an SSH remote as a web address by swapping `git@github.com:` for `https://github.com/` and dropping the trailing `.git`.
4. Take the basename of the URL as the visible text.
5. Wrap that text in OSC 8 escape codes, which are what make it clickable. The pattern is `\e]8;;URL\a`, then the text, then `\e]8;;\a`.

```bash
#!/bin/bash
input=$(cat)

MODEL=$(echo "$input" | jq -r '.model.display_name')

REMOTE=$(git remote get-url origin 2>/dev/null | sed 's/git@github.com:/https:\/\/github.com\//' | sed 's/\.git$//')

if [ -n "$REMOTE" ]; then
    REPO_NAME=$(basename "$REMOTE")
    printf '%b' "[$MODEL] 🔗 \e]8;;${REMOTE}\a${REPO_NAME}\e]8;;\a\n"
else
    echo "[$MODEL]"
fi
```

The link is printed with `printf '%b'` rather than `echo -e`, because `printf '%b'` interprets backslash escapes more reliably from one shell to another. When git returns no remote URL, the `else` branch prints the model name alone.

Save the script, for example as `~/.claude/statusline.sh`, and add a `statusLine` entry to `~/.claude/settings.json` with `type` set to `"command"` and `command` set to the script path. To follow the link, hold Cmd on macOS, or Ctrl on Windows and Linux, while you click the repository name.